An architect at a small software company is evaluating a Model Context Protocol (MCP) library published by an independent developer under a personal GitHub account. He assumes that the MCP project oversees it the way it oversees its own libraries.

That assumption does not hold for the MCP SDK Working Group, the group that keeps the official MCP SDKs consistent, conformant, and current with the specification. Third-party and community SDKs are out of its scope. The boundary is the modelcontextprotocol organization on GitHub (github.com/modelcontextprotocol): SDKs that live outside that organization are not governed by the group. The practical check is to look at which account or organization hosts the repository. Because this library sits under a personal account, the architect should not expect the SDK Working Group to govern it.